Nobody wants to write code that shifts a cache marker to the newest message each time a user replies. The Claude Messages API can do that bookkeeping itself: with each request it finds the final block that can be cached and makes it the cache breakpoint, while earlier content is read from cache. The feature is automatic caching, and it needs only one `cache_control` field at the top level of the request body. On Amazon Bedrock (`bedrock-runtime`) that field returns a 400 error, so markers on content blocks are required there.